Does a position of 1 in a Claude API citation mean the first item or the second? That depends on the unit. Pages are numbered from 1, so page 1 is the first page, and page numbers appear when the cited document is a PDF. Characters and content blocks are numbered from 0, so index 1 is the second one. Character indices identify a plain text document as the origin, and block indices identify a custom content document, whose blocks the developer provides.